**Listing session threads on Claude Platform on AWS**

*We use Claude Platform on AWS. Do I just send my usual bearer token to api.anthropic.com to list a Managed Agents session's threads?*

Claude Platform on AWS has its own host, and the request is signed with AWS credentials instead. The call to List Session Threads (Managed Agents beta) looks like this:

```bash
curl https://aws-external-anthropic.$AWS_REGION.api.aws/v1/sessions/$SESSION_ID/threads \
    -H 'anthropic-version: 2026-10-21' \
    -H 'anthropic-beta: managed-agents-2026-04-01' \
    --aws-sigv4 "aws:amz:$AWS_REGION:aws-external-anthropic" \
    --user "$AWS_ACCESS_KEY_ID:$AWS_SECRET_ACCESS_KEY" \
    -H "x-amz-security-token: $AWS_SESSION_TOKEN" \
    -H "anthropic-workspace-id: $ANTHROPIC_AWS_WORKSPACE_ID"
```

The region appears twice, in the hostname and in the `--aws-sigv4` value. The `--user` option carries your access key ID and secret access key. The example also sends the session token in `x-amz-security-token` and the workspace ID in `anthropic-workspace-id`, along with the version and beta headers.